`https://platform.claude.com/docs/en/build-with-claude/prompt-engineering/prompting-claude-fable-5-2.md` is the Claude Platform prompting page for Claude Fable 5.2 and Claude Mythos 5.2. One of its topics is instructions and harnesses that were written for earlier models. It also supplies prompt text and advice on effort, early stopping, approvals, code ownership, progress updates, subagents, built-up caution, and reports and refusals. The page gives an order in which to apply that advice.